**Q: Swapped the model ID in a working Claude API integration and now every call dies with a 400 saying `role 'system' is not supported on this model`. I thought all Claude models took system prompts?**

The error is about an entry inside your `messages` array that has `role: "system"`, which is a different thing from the top-level `system` field where a system prompt normally goes. Such an entry is called a mid-conversation system message, and the Claude API supports it only on some models. Your request contains one, and the model you switched to is among those that reject it with this 400.

Search your `messages` for an object like the one below. As long as it stays in the array, the request needs a model that supports mid-conversation system messages.

```typescript
{ role: "system", content: "Terse mode enabled - keep responses under 40 words." }
```